**Avoiding a one-sided design doc with no history**

A design doc should compare options honestly and acknowledge earlier attempts. In Claude Cowork, both qualities come from the wording of the prompt. To get a true table of trade-offs and not an argument for whichever idea came first, require "two or three approaches with trade-offs." To get citations of previous work, drawn from a search of the wiki and old RFCs (design proposals), ask explicitly with words such as "Look up prior art."